**We hold a fair number of private positions, and getting materials ready for our valuation committee is a recurring job. Does Anthropic describe any role for agents there?**

It does. Anthropic's guide "The AI investment firm" says that for private holdings, agents assemble the valuation support pack for the valuation committee. The pack includes comparables and a memo. The guide places this task inside its use case on checking the fund administrator's net asset value (NAV), next to code that reconciles positions, prices, accruals, and fees against the administrator's figure. The role it gives the agents for private holdings is putting together the supporting material that the committee receives.